`message.role` is the reliable way to read the role of a message instance built with `.new` in v2 of the Claude API Ruby SDK (API version `2026-10-21`). On such an instance, `to_h` contains no `:role` key and `message[:role]` gives `nil`. The migrated pattern selects typed messages with `grep` and then maps the method:

```ruby
typed = messages.grep(Anthropic::MessageParam)
roles = typed.map(&:role)
```